A veterinary scheduling bot on Claude Opus 4.5 always forces a call to its calendar tool and uses custom randomness settings tuned months ago. The developer now wants Claude to reason through tricky bookings first and wonders whether those settings carry over.

On this model, reasoning means extended thinking: thinking type `"enabled"` with a `budget_tokens` budget, a deprecated setting for models without adaptive thinking. It restricts both of the bot's habits.

First, `tool_choice` supports just two values, `auto` and `none`, so the forced calendar call can't stay. The developer sets `tool_choice` to `auto` on requests that need tools. Second, the sampling parameters `temperature`, `top_p`, and `top_k` are limited while thinking is on, so the tuned values need checking against the Claude API's sampling parameter rules before release.